**Blockchain accounting in Claude Code**

For blockchain accounting workflows, ledger management and transaction analysis inside Claude Code, TRES Finance provides an official plugin. Anyone looking for its contents can open the GitHub repository anthropics/claude-plugins-community and go to the `tres-finance-plugin` folder. The company's website is tres.finance, and the package itself is called the TRES Finance plugin.